# What a GitHub repository contributes to a Claude project

Claude's GitHub integration lets you add files and folders from a repository to a project's knowledge, where Claude can read them while helping with development work. Three properties determine what Claude sees.

The first is scope. The integration syncs files, meaning their names and their contents, from a repository on a specific branch. Commit history, pull requests and other metadata are not retrieved. Claude can therefore discuss the code in a synced file, but the sync gives it no record of the commits or pull requests behind that code.

The second is freshness. A repository keeps changing after you add it to a project. Clicking "Sync now" fetches the latest changes and updates every file and folder that you previously selected. Refreshing is most useful before a new analysis or after significant changes to the repository. To change which files and folders Claude analyzes, use the separate "Configure files" icon.

The third is access. Viewing synced content depends on your continued access to the repository. Once you lose that access, its contents are no longer viewable in any project where it had been added, and Claude removes the repository preview. Conversations that took place in those projects are kept, so the discussion history survives even though the files can no longer be viewed there.